The design-space-explore skill in Anthropic's Claude for Manufacturing plugin applies each confirmed parameter set to a CAD model one variant at a time. It follows the sequence given in `adapt-prior-model.md`: open the base model read-only, save as the variant's new document (or its named configuration), apply the parameters, verify the result, and confirm that the base did not move. The base model is the original design from which the variants are made.